Rafael's startup signs in through Okta. Each time a tester tries the Claude gateway login, the callback address carries a different port number, and he has been adding them to Okta one at a time.

Claude Desktop on 3P uses a free loopback port for each sign-in redirect when `redirectPort` is unset. That suits Entra ID, which accepts any loopback port. Okta requires an exact port match, so Rafael fixes the port with this integer in the `inferenceGatewayOidc` object:

```json
{
  "clientId": "<client-id>",
  "issuer": "https://idp.example.com",
  "redirectPort": 8765
}
```

The number 8765 is his own choice. He then registers `http://127.0.0.1:<port>/callback` at Okta, here `http://127.0.0.1:8765/callback`. If `redirectHost` were set to `localhost`, the address to register would be `http://localhost:<port>/callback`.